**Reading two errors on a solar installer's dashboard**

The on-call developer at a solar panel installer finds two 400 `invalid_request_error` messages from the Claude API, one from the quote generator and one from the roof survey summarizer. Each text identifies its own mismatch.

```text
"thinking.type.enabled" is not supported for this model. Use "thinking.type.adaptive" and "output_config.effort" to control thinking behavior.
```

Here the quote generator asked for extended thinking, `thinking: {"type": "enabled"}`, on a Claude 4.7 or later model, which doesn't support it. The fix is adaptive thinking.

```text
adaptive thinking is not supported on this model
```

The summarizer made the opposite mistake. It sent `thinking: {"type": "adaptive"}` to a model that supports only extended thinking, meaning Claude 4.5 or earlier. That service should send `thinking: {"type": "enabled", "budget_tokens": N}`, with a number in place of `N`.